Suppose a gateway returns both `claude-sonnet-5-5` and `claude-sonnet-5` from `/v1/models` at a time when Claude Code's built-in `sonnet` alias resolves to `claude-sonnet-5-5`. Only `claude-sonnet-5` gains a new row, because the alias row already stands for the other model. Duplicates are also avoided for an ID identical to an existing row's and for an alternate spelling of the same Fable version. These matching rules govern how gateway model discovery adds rows to the `/model` picker.